An Anthropic organization can register an external OIDC (OpenID Connect) identity provider that it trusts for the RFC 7523 jwt-bearer grant. To read such a registration from Terraform, a configuration uses Anthropic's own provider, published as `anthropics/anthropic` and currently in public beta. The data source that exposes the trusted identity provider's record is called `anthropic_federation_issuer`.